Default limits on `/v1/organizations/usage_report/messages` are set per granularity and sit below the maximum limits. At `1d` the default is 7 time buckets against a maximum of 31. At `1h` it is 24 against 168, and at `1m` it is 60 against 1,440. Each bucket aggregates usage over one fixed interval. The endpoint belongs to Claude Platform's Usage and Cost API, a legacy API for Claude Console organizations; the beta Usage and Cost Analytics API is the one to use for new integrations.